**`web_fetch` takes no paths, `web_search` takes some**

`web_fetch` domains in Claude Managed Agents (beta header `managed-agents-2026-04-01`) cannot include a path, so `example.com/*` is rejected and `example.com` is the replacement. `web_search` domains may end in a path suffix such as `example.com/blog`. That path must be free of spaces, `?`, `#`, `$`, `,`, `|`, `^` and `!`. A single trailing `/` on a domain is ignored. Both of these JSON config entries are well formed:

```json
[
  { "name": "web_search", "allowed_domains": ["example.com/blog"] },
  { "name": "web_fetch", "allowed_domains": ["example.com"] }
]
```